**How much adding summaries to embeddings improved retrieval**

Recall climbed from 0.66 to 0.7142, Mean Reciprocal Rank from 0.74 to 0.7733 and precision from 0.43 to 0.4533 when chunk summaries were embedded alongside headings and text. These averages cover 100 questions, and the lower figure in each pair belongs to a basic retrieval augmented generation pipeline. They were recorded in Anthropic's Claude Cookbook RAG guide (July 2, 2024), with Claude 3 Haiku generating answers and Claude 3.5 Sonnet judging them; a fresh run on current models is expected to give different absolute numbers. The technique behind the gain is the guide's Level 2, Summary Indexing.